After following both recommendations for async tool calls on the Claude API, a developer of a museum cataloging agent still finds an occasional missing status note. The agent has a tool that lets Claude send the curator a message, and it answers calls to `wait` (the tool Claude uses to wait for running calls) with the recommended text, such as `A result arrived.` when a result comes in.

A gap like this isn't necessarily a bug in the loop. Both measures raise the likelihood that the application receives Claude's reply or report, but neither guarantees it. Claude can still write text and then call `wait`, and on some models that text can arrive as a `thinking` block that is empty at the default `thinking.display`.

The model matters too. The recommended wait-answer text helps less on Claude Fable 5 than on the other models.